A production planner adds up open customer orders and gets a total below zero. He needs a usable demand figure without losing what the order system actually recorded.

The data-consolidate skill in Anthropic's Claude for Manufacturing plugin handles this with two flags on `sales_orders` and fulfilment rows. When every line of that record type from one source system is negative, `sign_convention` fires. The `qty` field then holds the absolute value, and the original signed number stays in `qty_verbatim`. The rule is stated in the figures block once per source system, and a demand total is never negative.

If some lines are negative and others positive, `mixed_sign` fires instead. In that case no sign is changed and no total is computed for that record type until the plant says what the signs mean, so the planner would have to supply that answer first.